**First steps when risk detection is missing from a self-hosted Managed Agents console**

Risk detection is the feature of a self-hosted Claude Managed Agents server that reviews agent sessions and flags risky ones. When it doesn't appear in the console on your server, read the server log first, and restart only afterward.

On Docker Compose, this command shows the logs:

```bash
docker compose logs migrate cma-server
```

On Kubernetes, use this one:

```bash
kubectl -n cma-server logs -l anthropic.com/role=server --tail=-1 --prefix
```

1. **Rule out deployments where the feature is off.** A server that uses your own authorization service doesn't run risk detection. Neither does a server set up for several tenants, or one set up to reject calls that have no workspace. For those last two setups, the startup log contains `risk_detection.serve stays off`.
2. **Check the release.** If your release doesn't include risk detection, upgrade the server to one that does.
3. **Check the setting.** When the settings file has `risk_detection.serve` set to `false`, remove it and apply the change. Docker Compose has a second place to look: if `.env` sets `CMA_RISK_DETECTION__SERVE`, delete that line and restart the server.
4. **Check the proxies.** Every proxy has to pass `/cma-server/console/features` along with the caller's `Authorization` header.

Take care with the terminal if a fix on Docker Compose involves `docker compose up`. It must have no `ANTHROPIC_`, `CMA_`, `SSL_CERT_`, or proxy variables set. Also reuse the `COMPOSE_FILE` value or the `-f` options that originally started the stack.